Naming the export or document that would fill the gap is the required response when a file-based system lacks data a connector would have supplied. The condition is that the plant profile's `### Systems` section marks the system as `file`, which records the plant's own decision at onboarding. Claude receives this instruction from `shared/replies.md`, the set of reply rules that all skills in the Claude for Manufacturing plugin share.